So that a triage built on default assumptions is labeled as such, Anthropic's claude-for-legal privacy-legal plugin marks it in two ways. Each finding block, along with the reviewer note, carries the tag `[PROVISIONAL]`. The output also ends with a message saying that the run was generic and directing the user to a 2-minute setup command, which calibrates later output to the user's regulatory footprint, privacy policy commitments and risk appetite:

```
/privacy-legal:cold-start-interview
```

Both labels belong to provisional mode in the use-case-triage skill.